**Handling rules for Claude Fable 5.2 `thinking` blocks**

`thinking` blocks returned by Claude Fable 5.2 through the Messages API come with two handling rules. First, pass each one back unchanged on every turn, empty blocks included. Second, replay a stored conversation through the account that produced it or through an account linked to that one. The API drops Claude Fable 5.2 thinking blocks that another account produced.